**Is `anthropic-version` mandatory on `/v1/organizations/me`?**

*I was under the impression that this endpoint demands a version header plus a handful of others. What does it take?*

For the Claude API's Get Current Organization endpoint, `GET /v1/organizations/me`, just one header is listed: `anthropic-version`, and it is an optional string, not a required one. When you do send it, it looks like `anthropic-version: 2026-10-21`. Keep in mind that the endpoint reports on the organization associated with the authenticated API key, so the request still carries your key. A typical call includes both:

```bash
curl https://api.anthropic.com/v1/organizations/me \
    -H 'anthropic-version: 2026-10-21' \
    -H "Authorization: Bearer $ANTHROPIC_API_KEY"
```